A freelance journalist is working on a long article about municipal water pricing. She wants Claude to search the web for her, pull the text out of the pages it finds, and keep going through several rounds of follow-up questions. She asks a colleague whether some add-on covers all three jobs.

One option is Exa Deep Research, a plugin listed in the Claude marketplace. Its listing describes it in one line: "Exa web search, content fetching, and multi-step research via MCP tools and skills." That matches her needs: Exa AI web search finds the pages, content fetching and extraction gets their text, and deep research handles work that takes several steps.

The plugin delivers these in two forms, MCP tools and skills. She can find the listing at claude.com/marketplace/plugins/exa, which also carries a link to view the plugin's source.